On a shared build server, a systems administrator points three runner processes at one scratch folder and keeps the hook scripts in a directory anyone can edit. The runners belong to a Claude Code self-hosted environment (public beta, Team and Enterprise plans) and execute arbitrary, model-directed code.

Production calls for per-runner filesystem isolation. Each runner process should get its own working directory that no other process on the host can read or write, so the shared scratch folder has to be split up and locked down.

Three things should also be read-only to the session: the directory set with `--hooks-dir`, the operator's wrapper script, and the host's `~/.claude/`. He can do that by building them into the image or by mounting them read-only.